The `delete` method of `client.user_profiles` in Anthropic's Python SDK takes the `uprof_` ID of a user profile, the Claude Platform record for one end customer, and deletes that profile. It calls `DELETE /v1/user_profiles/{id}`, and the result can't be undone.

```python
client = anthropic.Anthropic()

deleted = client.user_profiles.delete(profile_id)

print(deleted.id)
```

Here `profile_id` holds the stored ID. The response repeats that ID, readable as `deleted.id`, together with `"type": "user_profile_deleted"`.